A team that wants to run its own Claude Managed Agents server, for instance to let agents clone and push to its Git repositories, first needs access to the self-hosted offering. The way to ask for it is to contact the Anthropic account team. Members of a Claude Console organization that already holds access to self-hosted Claude Managed Agents sign in to the Console and select that organization.